Henrik is building a travel-planning assistant that talks with people over many exchanges and takes actions along the way. His only test is a list of one-off questions with one answer each, and two candidate models look identical on it.

The tie may come from the test's form. The audit checklist of the eval-audit-and-sweep skill, from Anthropic's "Picking the Right Model" workshop, says the *shape* of the interaction in an eval should match the intended use. A single-turn question-answering eval will not capture gains or regressions that only appear in long multi-turn or agentic settings. The mismatch runs the other way too: an agentic eval will not isolate single-step reasoning quality. The checklist has Claude check whether the shapes match and name any obvious divergence upfront, so Henrik knows how far his question-and-answer scores carry over to a conversational agent.